**Claude Code issue links on gitlab.com**

*New to Claude Code, and my repo is on gitlab.com. Are clickable issue references a GitHub-only thing?*

No, gitlab.com is covered. When the repository that Claude Code identifies from your git remote is on gitlab.com, a reference that Claude writes as `owner/repo#123` links to GitLab's issue address:

```
https://gitlab.com/owner/repo/-/issues/123
```

The path includes a `/-/` segment before `issues`, which the GitHub version of the link doesn't have. Your terminal needs hyperlink support, and if Claude Code doesn't detect it, setting `FORCE_HYPERLINK` to `1` turns the links on. One limit matters for GitLab users in particular: only the two-part form is linked, so a nested path such as `group/subgroup/project#123` stays plain text.